Solar panel readings flow into a Go service that already holds a session with a local Model Context Protocol (MCP) server. Its maintainer wants Claude to query inverter status through that server and has started writing structs to translate tool definitions.

The Anthropic Go SDK makes those structs unnecessary. Its `mcp` subpackage, built on the MCP Go SDK, holds client-side MCP helpers that convert MCP types to Claude API types:

```bash
go get github.com/anthropics/anthropic-sdk-go/v2/mcp
```

`mcp.NewBetaTools(tools, session)` converts the server's tools for `client.Beta.Messages.NewToolRunner()`, the tool runner that executes calls automatically. If the server also publishes a daily summary prompt, `mcp.ToMessage(message)` converts its messages one at a time into Claude API format. For resources such as a panel datasheet, `mcp.ResourceToBlock(resource)` returns a content block, and `mcp.ResourceToFile(resource)` returns a file object ready for upload.